A user who describes a device or drug clearly and completely is not meant to face follow-up questions when starting a protocol with Anthropic's clinical-trial-protocol skill. Claude is told to ask more only when what it was first given is ambiguous, unclear or lacking critical details that protocol development requires. These conditional follow-ups are called optional discovery questions, and they form Step 2.6 of the Clinical Trial Initialization Skill in the anthropics/healthcare GitHub repository.